**Calling List External Storage with curl on the Claude API**

List External Storage, a beta endpoint of the Claude API, can be called with curl against the host `api.anthropic.com`. The command sends three headers: `anthropic-version` set to `2026-10-21`, `anthropic-beta` set to `efs-2026-10-01`, and `Authorization` with a Bearer value taken from the `ANTHROPIC_API_KEY` environment variable. It returns the organization's External Storage, newest first.

```bash
curl https://api.anthropic.com/v1/organizations/external_storage \
    -H 'anthropic-version: 2026-10-21' \
    -H 'anthropic-beta: efs-2026-10-01' \
    -H "Authorization: Bearer $ANTHROPIC_API_KEY"
```